A support engineer named Halima wants two additions to Claude Code: something she types herself to get a handover note, and something Claude can use on its own to look up a ticket. She also needs both ready the moment a session opens, since her first message usually mentions a ticket.

A Claude Code mod can add both. A command is for the user to run, and a tool is for Claude to call. She registers them in a `session.start` hook, which Claude Code waits for before the first prompt, so whatever is registered there is available from the first turn.

```javascript
on('session.start', async ($, e, next) => {
  await $.tool.register({
    name: 'ticket',
    description: 'Look up a ticket by its id and return its title and status',
    inputSchema: { type: 'object', properties: { id: { type: 'string' } }, required: ['id'] },
  })
  await $.command.register({ name: 'handover', description: 'Print the handover note' })
  return next(e)
})
```

A `command.run` hook then handles the command, and a `tool.call` hook handles the tool.